Before letting Claude reach Google Cloud from Slack, an infrastructure lead named Salome has a worry: someone in the channel might ask Claude to create a fresh key or token that outlives the conversation. She has started a handwritten list of endpoints to forbid.

Claude Tag's federated Google Cloud identities have a setting for this, **Block requests that mint new credentials**, and it's on by default. While it's on, Agent Proxy refuses requests to Google's credential-minting and credential-delivering endpoints, including over gRPC, before they reach Google and whatever IAM would allow. Exactly which requests it refuses is current behavior and may change.

Salome leaves the checkbox selected when she connects the identity. The block is best effort and doesn't replace least-privilege IAM, so she also grants the identity only the permissions Claude's work requires.